On a collaborative fiction site, writers type a premise and get back a plot outline as JSON from `claude-opus-5-6`. The developer assumed that forcing a fixed shape meant every successful call would hold an outline. Then one user's prompt produced a message declining the request, and the page renderer crashed.

Structured outputs on the Claude API don't switch off Claude's safety and helpfulness properties. When Claude refuses for safety reasons, the refusal message takes precedence over schema constraints, so the output might not match the schema. The HTTP status is still 200, the response has `stop_reason: "refusal"`, and the generated tokens are billed.

In Python, given a `response` from `client.messages.create`, branch before parsing:

```python
if response.stop_reason == "refusal":
    print("Claude declined this request.")
elif response.stop_reason == "end_turn":
    texts = [block.text for block in response.content if block.type == "text"]
    outline = json.loads(texts[-1])
```